**Kotlin LSP: categories and developer tier**

Kotlin LSP, a plugin that gives Claude real-time Kotlin code intelligence via kotlin-language-server, appears in the Claude marketplace under two categories, Engineering and Code. Its developer tier is Verified. The marketplace explains that Verified plugins come from developers whose identity Anthropic has verified, so the label on Kotlin LSP means that Anthropic has verified the identity of its developer.